An unexpected login prompt in Claude Code, after setup for Claude Models on Google Cloud (Anthropic managed), calls for provider troubleshooting, and so does a `/status` screen whose `API provider` line lacks `on Google Cloud`. Clear `CLAUDE_CODE_USE_BEDROCK`, `CLAUDE_CODE_USE_FOUNDRY`, and `CLAUDE_CODE_USE_ANTHROPIC_AWS` out of the shell and the settings files. Confirm that the version is 2.1.307 or later:

```bash
claude --version
```

Finally, verify the switch that sends model requests to this Anthropic-run provider: `CLAUDE_CODE_USE_ANTHROPIC_GOOGLE_CLOUD` has to be set to `1`. Restart Claude Code once a variable has changed.